**Anthropic Java SDK: versions 0.1.0-alpha.1 and 0.1.0**

The Anthropic Java SDK (anthropic-sdk-java) began with version 0.1.0-alpha.1, dated 2024-12-09, which held the initial commit. Several alpha versions followed through January 2025. Version 0.1.0 was released on 2025-01-31, and its one new feature was a set of client helpers for discriminated union variants that have one required property. A discriminated union is a type whose value is one of several tagged variants.